A sewing-pattern app resizes garments from a customer's measurements. Its developer wants Claude to reason through the arithmetic before it answers, to do so thoroughly, and to return a readable account of that reasoning. In the Claude API TypeScript SDK, this is adaptive thinking, a mode that needs no fixed token budget. It is requested through the regular `client.messages.create` method.

```typescript
import Anthropic from "@anthropic-ai/sdk";

const client = new Anthropic();

const response = await client.messages.create({
  model: "claude-opus-5-6",
  max_tokens: 16000,
  thinking: { type: "adaptive", display: "summarized" },
  output_config: { effort: "high" },
  messages: [
    { role: "user", content: "Grade this skirt pattern from a 72 cm waist to 81 cm." },
  ],
});
```

Claude Opus 5.6 always thinks, so `type: "adaptive"` matches what happens when `thinking` is left out. The other two settings change the result. `display: "summarized"` fills in thinking text that is otherwise empty on this model, and `effort: "high"` raises the depth above the Opus 5.6 default of `medium`.